Midway through a live session, a cycling-route agent's application tries to let it read a new trail-conditions site, and the update comes back with a 400. The nightly scheduled run, configured with the same site, starts normally but never cites it.

Both outcomes follow from one mismatch in Claude Managed Agents (beta). The environment uses `limited` networking, and an enabled web tool has an `allowed_domains` entry outside the environment's `allowed_hosts`. Creating a session with such an entry fails with a 400 error, and a session update that adds one fails the same way.

Deployments are the exception. A session that a deployment starts, on its schedule or through a manual run, is created despite the mismatch, and the tool returns nothing from hosts outside `allowed_hosts`.

The fix is to add the trail site's host to `allowed_hosts`, which also opens it to sandbox code, or to drop the tool entry.